Token introspection by the MCP server determines what happens to tokens already issued when an agent is stopped through Keycloak. In a realm that accepts workload authorization grants from a self-hosted Claude Managed Agents deployment, each agent and subagent has its own user, and the administrator stops an agent by disabling each user that the deployment's operator names. Unless the MCP server introspects a token each time, an issued token can work for 5 more minutes.